While reading gateway logs at an insurance brokerage, an analyst named Hollis notices dozens of requests from Claude, a few minutes apart at most, all carrying an identical token ID. He suspects a bug or a stolen token.

This is normal behavior in Claude Tag's federated agent access. The token ID is the `jti` claim, and Claude reuses one token for a session's requests to the same gateway for about five minutes. The reuse ends earlier if the gateway answers 401 to that token. A plain 403 from the gateway doesn't refresh it, so after a 403 Hollis can expect to keep seeing the same `jti` on later requests. A repeated `jti` within that span needs no fix on Claude's side.